Developers who bring their own eval runner for a Claude-powered app have two checks to carry out themselves before iterating on the score: reading the served `model` from the response, and confirming that retries are counted and back off with jitter. The first guards against silent server-side substitution. Both assertions come built in, on by default, in the eval runner scaffold named `runner-scaffold.mjs`.